Priya maintains a small Python service that lets Claude look up warehouse stock levels. The lookup code lives in a helper program that her service launches, watches and restarts, and when a call misbehaves she has to follow it across two processes.

The Claude Agent SDK for Python offers custom tools for this case. A custom tool is a Python function offered to Claude and implemented as an in-process SDK MCP server, which runs inside her application. Compared with an external MCP server, she gains five things. There is no subprocess to manage. Tool calls perform better because they carry no IPC (inter-process communication) overhead. Deployment is a single Python process instead of several. Debugging is easier because all the code runs in the same process. Direct Python function calls with type hints give type safety.

She defines each tool with the `@tool` decorator, bundles them with `create_sdk_mcp_server`, and uses them through `ClaudeSDKClient`.